**Worked example: from a trend to a single purchase with Subtotal: For Brands**

An insights analyst at a brand wants to understand recent buying. The brand uses Subtotal, which supplies verified purchase history that consumers choose to share, and the analyst has added the Subtotal: For Brands plugin to Claude. The plugin exists so that marketing, insights and operations teams can ask in plain English, with no SQL to write and no report to export.

**Start wide.** The analyst types, "Show the monthly trend and our spend by retailer." Both are among the questions the plugin supports, alongside top products, average order value and repeat buyers. Questions may cover purchases, items, brands, retailers and connections.

**Narrow the view.** A follow-up asks, "What are our top products, and what is the average order value?"

**Open one purchase.** To see what lies behind the totals, the analyst asks Claude to open a single purchase. The plugin shows that purchase's items, prices and quantities.

**Check a connection.** The last request is for one connection's activity history. That history records when the connection was created, activated or disconnected, and who did it.

The plugin's tool list includes names that match these subjects: `ask`, `get_metric`, `get_product`, `get_purchase`, `list_connection_purchases`, `get_connection` and `get_connection_activity`.